What the customer wants, what was promised and what remains open are the three questions a person catching up on a GoHighLevel thread can have answered in one summary. That summary draws on the entire conversation with the customer, whether it took place over SMS, email, chat or calls. MakeBox's Conversations & SMS for GoHighLevel plugin produces it through the skill named `summarize-conversation`.